**`data/connect-token` and `docker compose up -d`: the startup pair**

`data/connect-token` must hold the connect token before a Claude Enterprise MCP tunnel stack starts on Docker Compose. From the deployment directory, write it:

```bash
(
  sudo -v && printf 'Connect token: ' && read -rs TOKEN; echo
  [ -n "$TOKEN" ] && printf %s "$TOKEN" |
    sudo install -m 0400 -o 65532 -g 65532 /dev/stdin data/connect-token &&
    sudo ls -l data/connect-token
)
```

A correct write produces a listing with the current time and a size above zero. The second and last step starts the stack:

```bash
docker compose up -d
```